**Getting the channel identifier from a set-up error (Claude Tag API, beta)**

A request that sets up a Slack channel through the beta Claude Tag organization API can end in an error that still identifies the channel it set up. The identifier is a string beginning with `slch_`, found in the details field `slack_channel_id`. Three detail objects provide it. Their codes are `slack_channel_set_up_settings_refused` (`BetaSlackChannelSetUpSettingsRefusedErrorDetails`), `slack_channel_set_up_settings_conflict` (`BetaSlackChannelSetUpSettingsConflictErrorDetails`) and `slack_channel_set_up_environment_not_found` (`BetaSlackChannelSetUpEnvironmentNotFoundErrorDetails`).

```
slack_channel_id: string
```